**Picking the model behind auto mode's checks**

Priya maintains the shared terminal setup for a small backend team. She wants to decide for herself which model judges tool calls when her colleagues run Claude Code in auto mode, the permission mode in which a classifier decides whether a tool call goes ahead.

Claude Code 2.1.302, released October 16, 2026, added the `CLAUDE_CODE_AUTO_MODE_MODEL` environment variable for this. It chooses the model that the client-side auto mode classifier uses. Priya sets it in the environment where Claude Code starts, after checking the installed version:

```
claude --version
```

The variable has one limit she should pass on to the team. It does not change the model for server-side auto mode, so a session that relies on the server-side classifier is unaffected by it.